"Why did this metric move?" and "Which segment caused it?" are questions that store operators can put to a Claude agent, along with pace against a comparable period. Queries can also be run by an optional helper that only reads and is bounded by a budget on time and size. That helper is the analysis delegate, and it belongs to the merchant agent in the open-source Claude for commerce blueprint.